**Can I deserialize organization and workspace results from the Claude Rate Limits API into the same struct?**

Only partly. The envelope is shared: both endpoints return a `data` array and `next_page`, and every entry has `group`, `models` and `limits`. The identifying fields differ:

- An entry from `/v1/organizations/rate_limits` has `id` and `"type": "rate_limit"`.
- An entry from `/v1/organizations/workspaces/{workspace_id}/rate_limits` has `workspace_id`, `rate_limit_id` and `"type": "workspace_rate_limit"`.

A struct that requires `id` won't fit workspace entries, so define two types with a common core, or branch on `type`. The items inside `limits` differ as well: organization limits are `{type, value}` pairs, and workspace limits also carry `org_limit` and `source`.